**Q: I've been poking around Zoom's Linux Video SDK and assumed a transcription message is just an `IZoomVideoSDKChatMessage`. Is it?**

It isn't. `IZoomVideoSDKChatMessage` represents a chat message, and a transcription message has its own class, `ILiveTranscriptionMessageInfo`. The transcription language is represented by `ILiveTranscriptionLanguage`. Both transcription class names begin with `ILiveTranscription` rather than `IZoomVideoSDK`.

The Zoom plugin's Linux API reference puts these three under "Session & Messages", together with two phone-related classes: `IZoomVideoSDKSessionDialInNumberInfo` for dial-in info and `IZoomVideoSDKPhoneSupportCountryInfo` for phone country info.